On-call setup in Claude Tag places two limits on Bundle attachments made through the Claude Tag API. The on-call Bundle can't be attached or detached, and a Slack channel or workspace that an on-call setup manages can't have Bundles attached or detached. In each case the attach request and the detach request both return `400`. The API is a beta feature that only Claude Enterprise organizations can use.